**Q: Claude API, Python tools. Best practices? Short list, please.**

Three guidelines apply when you write tool functions, the Python functions that Claude calls when it needs extra information:

- **Use descriptive names.** The function name and the parameter names should clearly indicate their purpose.
- **Validate inputs.** Check that required parameters aren't empty or invalid, and raise an error when they are.
- **Provide meaningful error messages.** Claude can see error messages and might retry the call with corrected parameters.

This short function follows all three:

```python
def get_current_datetime(date_format="%Y-%m-%d %H:%M:%S"):
    if not date_format:
        raise ValueError("date_format cannot be empty")
    return datetime.now().strftime(date_format)
```

The names say what the function does, the `if` statement validates the input, and the error text states exactly what went wrong.